Viktor owns a small web agency and has stared at a blank whiteboard for an hour, trying to split a client's site rebuild among three employees and an AI agent. He would sooner react to a draft than invent one.

Claude Academy's course "Building Effective Human-Agent Teams" supplies a prompt that asks an AI for that draft. It opens like this:

```
Here's my team and a project we're starting: [team members and what each is good at; the project and its deadline]. Propose a roster for a human-agent team that includes one shared AI agent like you.
```

Viktor replaces the brackets with his employees' names, their strengths, the rebuild and its due date. The AI is asked to propose a roster, a list of jobs and who does them, with a single agent shared by the whole team.